**My worker restarted and wasn't listening when grading ended. Can I still look up the verdict?** This is a Claude Managed Agents session with an outcome, and I saved the session ID.

Yes, you can poll for it. An outcome is a goal that a grader scores against your rubric, and Managed Agents (beta) exposes its status in two ways: the `span.outcome_evaluation_end` event on the stream, or the session resource. `GET /v1/sessions/{session_id}` returns an `outcome_evaluations` array, and every entry carries a `result`. With the Python SDK:

```python
from anthropic import Anthropic

client = Anthropic()
session_id = "your saved session ID"

session = client.beta.sessions.retrieve(session_id)
for outcome in session.outcome_evaluations:
    print(outcome.outcome_id, outcome.result)
```

If `result` reads `pending`, `running` or `evaluating`, the evaluation hasn't completed, so retrieve the session again later.